**Q: Beyond contacts and messaging, which tool names does the BoldTrail plugin for Claude list?**

The Claude marketplace listing for the BoldTrail plugin includes three more groups of tools. One group consists of `createTask`, `completeTask`, `getTasks`, `getAppointments` and `coach`. For a contact's property search alerts, the tools are `createSearchAlert`, `getSearchAlerts`, `deleteSearchAlert` and `goToSearchAlertsPage`. For offices and for ponds, which are BoldTrail's shared lead pools, the tools are `createPond`, `listPonds`, `getPondContacts`, `getNonPondContacts`, `listOffices` and `getOfficeMembers`. The plugin only recognizes the contacts, offices and records associated with the signed-in user's BoldTrail account and role, and every action is performed as that user.